**My homegrown Access Transparency verifier only knows leaf version `0x01`. Can I add `0x02` once I notice the log using it?**

Add it beforehand. A verifier you maintain instead of `axt-verify` needs a new version's fields, and the rule for which entries to rebuild, before your transparency log (in beta) starts writing that version. Neither the Activity Feed nor the proof endpoints say which version a leaf has.

A leaf is a version byte plus canonical JSON. Version `0x02` keeps the 11 required fields of `0x01` and adds optional `user_profile_id`. Rebuild each event under every version whose fields include all optional fields served as strings (every version when there are none), and under no other. One matching leaf hash verifies the event.